The `dpa-review` skill in Anthropic's claude-for-legal repository reviews a Data Processing Agreement (DPA) against the team's playbook, and it states that it does not draft a DPA from scratch. Sometimes the answer in a review is "use our template." When that happens, the skill has Claude pull the team's own template from the seed docs path recorded in the plugin's config CLAUDE.md instead of composing a new agreement.